**Three follow-up messages go to a busy Claude Managed Agents session in quick succession. Could they be handled out of sequence, or refused?**

A session that is `running` or `idle` accepts events, queues messages and processes them in order, so a busy agent handles your three in the sequence they were queued.

Two situations are exceptions. A session waiting on your client (`stop_reason: requires_action`) or paused at its budget (`budget_reached`) accepts only settle events, which resolve work already in progress: `user.tool_confirmation`, `user.tool_result`, `user.custom_tool_result` and `user.interrupt`. A new `user.message` isn't one of them. With async tools the rule loosens for the first case: a session waiting on your client usually accepts a `user.message` too.